Rafael owns his architecture firm's Claude Enterprise organization. Staff keep building handy workflows for Claude Cowork, and he wants to look over each one before it lands in the firm's shared library.

The org-level setting for skill and plugin publishing controls this. He finds it by searching Organization settings for "Publishing". It has three values:

- **Off:** users can't submit skills or plugins to the organization's library, though owners can still add them directly.
- **Requires review:** an owner, or anyone whose role has Libraries set to "Can manage", approves each submission under Requests before it is published.
- **Open:** submissions can publish without review.

Rafael chooses "Requires review". On Enterprise plans, a default applies if no one has chosen a value, and that default isn't the same for every organization, so admins should check what theirs is set to.